Getting AI tools to people almost immediately was the goal, because the landscape was changing very quickly. To meet it, the company worked closely with its IT security teams and gave this category of tool its own path for procurement and review. That is how co-founder Andy Fang explained DoorDash's approach around the introduction of Claude Code, speaking with Anthropic's Boris Cherny on Office Hours.